**I'm on Max, in the US, on Android 14, and my fitness app has months of workouts. Claude still shows nothing. I already looked under Settings > Apps > Claude > Permissions. What am I missing?**

You meet the eligibility rules for this beta (Pro, Max or Ultra, US, Android 14 or later), so look at the data path. Claude for Android gets health data through Health Connect, Android's hub for fitness information. Health Connect must be installed, and your fitness app must be connected to it. Its permissions are also managed separately from the screen you checked. Go to Settings > Apps > Health Connect > App permissions > Claude and grant access to the data types you want Claude to read.